After a non-interactive Claude Code run with `-p`, or a session launched with `--worktree --tmux`, the worktree folder (the session's separate git checkout) is still there once you exit. Cleaning it up is left to you. Git may reject the deletion when the worktree is locked, in which case you unlock it and then remove it:

```bash
git worktree unlock <path>
git worktree remove <path>
```

Windows users whose worktree has an NTFS junction should be on Git for Windows 2.54 or newer first. An unlocked worktree needs only the second line, `git worktree remove`.